A solo founder iterating on a real-estate listing writer has started drafting an export script. He assumes his eval output must be converted into some special format before it can become a browsable report, and he dreads keeping that script in sync every round.

In the claude-api skill's eval hill-climbing workflow (`/claude-api hillclimb`), that step does not exist for the standard layout. The workflow runs a fixed eval round after round, and each round already writes `summary.json`, `results.jsonl`, a `traces/` directory and `change.*` files describing what was altered. The report builder, either `build-report.mjs` or `build-report-lite.mjs`, reads exactly those files. Nothing extra has to be produced. He can drop the export script and run the builder with `node` or `bun` on `.claude/hillclimb/<flow>/` once the round's eval runner has exited.